**A consistent-looking gap that the sample cannot resolve**

Every run of one configuration landed at or below every run of the other, which looks like evidence of a real effect. The pass rates were 76.0% and 79.2%, a gap of under 4 tasks out of 114. Repeating the lower-scoring setup unchanged on different days gave anything between 85 and 93 passes, a wider band than the gap itself, so Anthropic could not measure an accuracy change at that sample size. The two configurations were cached and uncached Claude Sonnet 5 at default effort, in the September 8, 2026, prompt caching test on tau2-bench retail.